**Q: We run Claude Code on Amazon Bedrock. Is there a monitoring guide for that setup?**

Yes. Look for the guide titled "Claude Code Monitoring Implementation (Amazon Bedrock)", which gives detailed guidance on monitoring Claude Code usage on Amazon Bedrock. It lives on GitHub in the repository `aws-solutions-library-samples/guidance-for-claude-code-with-amazon-bedrock`, at the path `assets/docs/MONITORING.md`:

```text
https://github.com/aws-solutions-library-samples/guidance-for-claude-code-with-amazon-bedrock/blob/main/assets/docs/MONITORING.md
```

Don't confuse it with the Claude Code ROI Measurement Guide in `anthropics/claude-code-monitoring-guide`. That is a separate repository about measuring return on investment for Claude Code, covering telemetry setup, cost analysis, productivity metrics, and automated reporting. For usage monitoring specific to Amazon Bedrock, the `aws-solutions-library-samples` guide is the one to open.